Noah's agent has been preparing his meeting briefs and drafting replies to clients of his design studio. Pleased with the results, he wants to hand over his weekend too, starting with concert seats for Saturday.

He should expect less here. Claude Duet (research preview) is a proactive agent whose core functionality was built around work. During the research preview, personal errands such as booking tickets aren't quite as strong.

The jobs that suit Claude Duet are ones like researching a decision, scheduling a meeting, drafting email replies, or producing a slide deck or financial model. If Noah does try it on the tickets, he should read any approval request closely before tapping it. Claude Duet is built to check with him before important actions like making a purchase, though it won't always ask first, for example when it runs a task he has scheduled.